N26's plans for Anthropic's technology, as stated in Anthropic's customer story about the bank, were to pioneer adoption of the most advanced models and capabilities. These included new Claude versions and the Agent SDK, intended for addressing complex scenarios. N26 was also integrating Claude Code to support its engineering teams and boost their productivity.